**Q: I'm new at my company and went looking for Cowork in Claude Desktop. The settings page says "Cowork isn't enabled for your organization". Is there a switch I'm supposed to flip?**

That message under **Settings > Cowork** in Claude Desktop means your organization has turned off Cowork, so the fix is to ask an admin to turn it on. It also explains a missing option in the message box. On accounts with the legacy setup, where **Chat** and **Cowork** normally appear there as separate options, they are hidden while the organization has Cowork turned off. When you contact your admin, quote the message so that they know what to change.